Ravi, a data analyst, is used to typing short plugin names in Claude Code's shell commands, since `claude plugin details formatter` works for him. When he tries the same short name to check the plugin's settings, he gets nowhere and starts to doubt that the plugin is installed.

The settings command is stricter. `claude plugin configure`, in Claude Code v2.1.285 or later, doesn't accept a bare `name`. It needs the plugin's full `name@marketplace` id, exactly as `claude plugin list` shows it. When no loaded plugin has the id that was passed, the command exits `1` and prints:

```text
No installed plugin has the id "<plugin>".
```

Ravi looks up the id first and then passes it whole:

```bash
claude plugin list
claude plugin configure formatter@my-marketplace
```